A recipe app answers cooking questions in two ways. On a recipe page, the app already holds the relevant text before the user asks anything. In open chat, a custom lookup tool fetches recipes on demand. The developer has been pasting text into the prompt with hand-written labels like "[doc 3]" in both flows.

The Messages API of Claude Platform replaces those labels with `search_result` blocks, which hold text plus a source and title that Claude can cite. The API takes them in two places. For the recipe page, the block goes straight into the user message next to the question. For open chat, the lookup tool returns blocks in its `tool_result` content array, where all blocks must then be `search_result`. The block looks identical in both:

```json
{
  "type": "search_result",
  "source": "https://example.com/recipes/focaccia",
  "title": "Focaccia",
  "content": [{ "type": "text", "text": "Proof the dough overnight." }],
  "citations": { "enabled": true }
}
```